Survey Builder is a plugin for Claude made by Jotform Inc. and listed in the Claude marketplace. With it, a user can create, edit and share Jotform surveys from Claude. The plugin also covers what happens once a survey exists: it manages response collection and lets the user explore permitted replies.